How many commits and pull requests did the team create through Claude Code yesterday, and how many lines of code did it add or remove? An organization on the Claude API can answer those questions, and count Claude Code sessions too, from daily aggregated data. This use is known as developer productivity analysis, and the figures are supplied by the Claude Code Analytics API, an Admin API endpoint.